# Worked example: stretching a Claude Pro usage limit through an afternoon

Dana is on the Pro plan, has code execution enabled, and has spent hours in one chat with Claude Sonnet 5.5 drafting a product catalog. Settings > Usage shows her session limit is getting close, and the remaining work is routine: tidying descriptions and fixing capitalization.

**Step 1: she looks at the chat's length.** The conversation came near the context window limit (the information Claude can work with in one chat), so automatic context management summarized the earlier messages. That feature requires code execution. Her full chat history is preserved and Claude can still reference it. However, longer conversations that trigger this summarizing consume more of the usage limit, so she starts a new conversation for the cleanup.

**Step 2: she considers thinking.** On models that offer a thinking toggle, turning it off saves context space and usage when enhanced reasoning isn't needed. Thinking is always on for Claude Sonnet 5.5, as it is for Claude Opus 5.5, so the toggle isn't an option for her. The substitute on these models is a lower effort level.

**Step 3: she lowers effort.** Higher effort uses more tokens, and capitalization fixes don't call for Claude's most thorough responses.

**Step 4: she pares back tools.** Tools and connectors are token-intensive. Dana turns off the connected apps that this conversation doesn't need and writes, "Please don't search the web for this," since the task involves no current information. Managing tools this way helps both her available context window and her usage limit.